**Retrying a thread turn while the first attempt is still running**

Suppose a client on the Claude Messages API resends a continue request on a message thread (a beta, server-held conversation) before its first try from that response `id` has completed. The API refuses the overlapping request, and most often the request in the way is the client's own. There are two ways forward. One is to wait for the running request and use the `id` of its response for the next turn. The other is a replay, a new create request with the whole conversation. The refusal is a 400 error coded `thread_continue_in_flight`.